The skill `mailchimp-automation-flows` plans Mailchimp Marketing Automation Flows. It is included in Mailchimp Skills – Automations.app, a plugin listed in the Claude marketplace. The listing names four kinds of messages that the skill plans for: welcome, onboarding, re-engagement and lifecycle. Its plans are described as having clear timing, branches and exit rules.